**Do users need to raise the MCP token limit for every large tool?**

Claude Code users can leave the `MAX_MCP_OUTPUT_TOKENS` environment variable, which caps output tokens from Model Context Protocol (MCP) tools, unchanged when a tool declares its own size allowance for text. That declared allowance governs the tool's text content separately from the variable. It doesn't cover images, because tools returning image data still fall under the token limit. The per-tool declaration that gives text this independence is `anthropic/maxResultSizeChars`, which the server author sets under `_meta` in the tool's `tools/list` response entry.